**Q: I'm just starting with the Model Context Protocol and keep seeing "MCP client" mentioned. What is it, and where does it fit?**

In the Model Context Protocol (MCP), the MCP client is the communication bridge between your application server and MCP servers. An MCP server is the component that provides tools, such as an MCP server for GitHub. Your own server holds the MCP client and goes through it whenever it wants to reach those tools.

A useful way to picture the client is as your access point to everything an MCP server offers. If your application wants to learn which tools a GitHub MCP server has, or wants one of them run, the request goes to the MCP client, which talks to the MCP server on your behalf.